**Failure reasons about the personal account in a migration**

`source_equals_target`, `source_not_personal_org`, `user_not_member_of_source`, `user_not_sole_member_of_source` and `source_too_large` are values of `failure_reasons` on the Claude Compliance API's `account_migration_failed` activity, which records a personal Claude account not completing its migration into an organization. Here "source" is the member's personal account and "target" is the organization. The first four values share one meaning: the account is not a single-member personal account that can be migrated. `source_too_large` means the personal account holds more data than a migration can move.